**First argument: vault or credential? (Managed Agents, Ruby SDK)**

Adding a credential to a Claude Managed Agents vault and rotating that credential start with different IDs in Ruby. When adding, the opening positional argument is the vault's ID, as in `client.beta.vaults.credentials.create(vault.id, ...)`. When rotating, the opening argument is the credential's own ID, and the vault moves to a keyword. Copying the argument order of the first call into the second would put `vault.id` where `client.beta.vaults.credentials.update` expects `credential.id`.

```ruby
client.beta.vaults.credentials.update(
  credential.id,        # positional
  vault_id: vault.id,   # keyword
  auth: {
    type: "mcp_oauth",
    access_token: "xoxp-new-...",
    expires_at: "2026-05-15T00:00:00Z",
    refresh: {refresh_token: "xoxe-1-new-..."}
  }
)
```